Yuki maintains a home-made splitter in Python that holds Claude's streamed reply until it sees a period, exclamation mark or question mark, then passes each finished sentence to ElevenLabs for speech. The hotel-concierge demo works, but the voice sounds choppy between sentences.

The ElevenLabs WebSocket API, recommended in the Claude Cookbook's voice assistant notebook, removes both the splitter and the choppiness. Sentence-by-sentence synthesis sounds disconnected because each sentence is spoken as a standalone utterance. With the WebSocket API, text chunks are streamed directly to the text-to-speech engine as they arrive from Claude, and no sentence buffering is needed.

On the Claude side, the chunks are the ones Yuki already reads:

```python
with anthropic_client.messages.stream(
    model="claude-haiku-5-5",
    max_tokens=1000,
    output_config={"effort": "low"},
    messages=[{"role": "user", "content": transcription.text}],
) as stream:
    for text in stream.text_stream:
        ...  # forward each chunk to the WebSocket
```

The Cookbook script `stream_voice_assistant_websocket.py` includes WebSocket-based text-to-speech.